Reading a results table, a freelance developer notices that the row with the most known bugs fixed isn't the one marked as the default, and he wonders whether that is a mistake.

It is deliberate. The table comes from the pull request review crew in anthropics/claude-quickstarts, a group of Claude agents that reviews pull requests and fixes proven bugs. In its authors' tests on 98 pull requests, the plain Fable session fixed 55.0 of 73 known bugs and 110.0 other real faults, at $1.39 a pull request. The default Balanced setup fixed 52.7 known bugs and 117.3 other real faults, at $1.03. These are means over runs.

So the plain Fable session did fix a few more known bugs. The authors' stated reason for not making it the default is that Fable's model calls are kept at least 30 days.